# Tutorial: validating tool names that users type (TypeScript Agent SDK)

Suppose your application has a settings form where users enter tool names for permission rules, hook matchers, or the `tools` and `disallowedTools` options. The TypeScript Agent SDK exports two constants for checking such input, and both spell names the way those places expect. They are alpha, need Agent SDK v0.3.301 or later, and can be imported from `@anthropic-ai/claude-agent-sdk` or `@anthropic-ai/claude-agent-sdk/core`.

`BUILTIN_TOOL_NAMES` is a readonly tuple of Claude Code's built-in tool names, sorted alphabetically, with entries such as `Agent`, `Bash`, and `Read`. It holds no MCP tool names. Since its elements are string literals, indexing its type with `number` yields a union of the names.

`LEGACY_TOOL_NAME_ALIASES` has the type `Readonly<Record<string, string>>`. Its keys are earlier names that are still accepted, and each value is the current name. `Task` resolves to `Agent`, while both `KillShell` and `KillBash` resolve to `TaskStop`.

```typescript
import {
  BUILTIN_TOOL_NAMES,
  LEGACY_TOOL_NAME_ALIASES,
} from "@anthropic-ai/claude-agent-sdk";

type BuiltinToolName = (typeof BUILTIN_TOOL_NAMES)[number];

function checkToolName(name: string): "confirmed" | "unconfirmed" {
  const isBuiltin = (BUILTIN_TOOL_NAMES as readonly string[]).includes(name);
  const isLegacy = Object.hasOwn(LEGACY_TOOL_NAME_ALIASES, name);
  return isBuiltin || isLegacy ? "confirmed" : "unconfirmed";
}
```

Passing either test confirms a name. `checkToolName("Bash")` succeeds through the tuple, and `checkToolName("KillShell")` succeeds through the alias record.

The failing result is labeled "unconfirmed" instead of "invalid" on purpose. `BUILTIN_TOOL_NAMES` omits MCP tools and also some built-in tools, so a name that fails both tests may still be valid.